# Worked example: deciding when to compact a cached conversation

An application talks to Claude Opus 5.6 (`claude-opus-5-6`) through the Claude API with prompt caching turned on. It uses on-demand compaction (beta header `compact-2026-09-04`), which returns a `compaction` block summarizing the conversation when a request includes `"compaction": {"type": "summarize"}`. That request may follow any completed turn, so the timing is up to the application's code.

Suppose the developer picked a limit of 50,000 tokens, below the model's context window, and the last response reported these illustrative `usage` values:

| Field | Tokens |
| --- | --- |
| `input_tokens` | 900 |
| `output_tokens` | 1,100 |
| `cache_read_input_tokens` | 46,000 |
| `cache_creation_input_tokens` | 4,000 |

Without caching, the next request's size is estimated as `input_tokens` plus `output_tokens`. The output counts because the reply is sent back in the next request. Here that sum is only 2,000, which is misleading: under prompt caching, `input_tokens` covers just the tokens after the last cache breakpoint. Adding both cache fields gives 900 + 1,100 + 46,000 + 4,000 = 52,000. That exceeds the limit, so the application compacts. Sending the same messages to the token counting endpoint is another way to get an estimate.

The compaction call returns HTTP 200, but that status doesn't guarantee a summary. One is produced only if the summarization call ends normally with text and no tool call. Otherwise `content` is empty and `stop_reason` holds whatever the call ended with. The code therefore reads `stop_reason` first and replaces its history only when the value is `"compaction"`. For any other value it can keep the history and try again after a later turn. An attempt that produced nothing is still billed and shows up in `usage.iterations`, with zero usage if no call could be made.